**What content a running or late result may hold**

Nearly anything valid in an ordinary `tool_result` on the Claude Messages API is also valid when a slow call is answered asynchronously, whether in a result marked `running` or in one delivered later. One kind of content forces the ordinary path: let the tool complete, then answer the call a single time with a final first result. The content that async tools exclude from running and late results is the `tool_reference` block.